The `serde_json` crate is the way to read Claude API response fields that the Anthropic Rust SDK (in beta) has no type for. Add it with `cargo add serde_json`, convert the response with `serde_json::to_value()`, and index the resulting JSON by field name. A field that the response doesn't contain reads as null. Below, `new_field` is a placeholder name.

```rust
let message = client.messages().create(params).await?;
let fields = serde_json::to_value(&message)?;
println!("{}", fields["new_field"]);
```